# Method Plus Path: Reading the URLs of Claude Managed Agents

Every raw HTTP call to Claude Managed Agents is defined by a method and a path together, and a few patterns explain much of the session API. An agent is a stored configuration of model and tools, and a session is started from an existing agent. The calls below share these common headers, which include the beta header:

```bash
HEADERS=(
  -H "Content-Type: application/json"
  -H "x-api-key: $ANTHROPIC_API_KEY"
  -H "anthropic-version: 2026-10-21"
  -H "anthropic-beta: managed-agents-2026-04-01"
)
```

**A collection URL lists.** A plain `GET` on `https://api.anthropic.com/v1/agents` lists agents, and the same on `https://api.anthropic.com/v1/sessions` lists sessions. Each sends all four headers.

**An item URL depends on the verb.** Appending an ID gives `https://api.anthropic.com/v1/sessions/$SESSION_ID`. With `GET` it returns that session's details, and with `DELETE` it removes the session. Neither request has a body, so in cURL the whole difference is `-X DELETE`.

**An instruction to a live session is an event.** To interrupt a running session, a client posts to the session's `/events` path:

```bash
curl -X POST https://api.anthropic.com/v1/sessions/$SESSION_ID/events \
  "${HEADERS[@]}" \
  -d '{"events": [{"type": "user.interrupt"}]}'
```

Interruption and deletion are therefore separate operations, with different paths and different methods.

**Session files break the nesting pattern.** They are listed from `/v1/files`, and the session ID moves into a query parameter named `scope_id`:

```bash
curl "https://api.anthropic.com/v1/files?scope_id=$SESSION_ID" \
  -H "x-api-key: $ANTHROPIC_API_KEY" \
  -H "anthropic-version: 2026-10-21" \
  -H "anthropic-beta: managed-agents-2026-04-01"
```

The response lists the files associated with that one session, and this request also carries the `managed-agents-2026-04-01` beta header.